**The wording "side by side" in Claude scenario prompts**

In a chat prompt to Claude about budget scenarios, two phrases shape the result. Asking for the scenarios "side by side" and for a toggle "between dollars and percentages" is what produces one comparison view. That view places the stacked bars next to each other under a switch for the two units, rather than delivering three separate charts.